**Q: Can I tighten tool permissions for one live Claude Managed Agents session without cutting a new agent version?**

You can. A session's `agent.tools` and `agent.mcp_servers` can be updated mid-session, including permission policies and the domain lists of the web tools, and no new version of the agent is created.

Three conditions apply. The change is session-local, so it affects only that session. It is a full replacement, so send the complete list you want rather than just the difference. Finally, the session must be `idle`; if it is `running`, interrupt it first with a `user.interrupt` event.